`ambiguous_register` is the claude-for-manufacturing intake form's list of fields stated contradictorily. When it has an entry on a field the quote depends on, the intake form contract has `quote-build` quote against one value, name which one, and state the other explicitly. The contract also covers `quantities`: if it holds only one entry although quantity breaks were requested, `quote-build` quotes what is there and states that breaks were not captured. The worked example's line has two entries:

```yaml
quantities:
  - { qty: 250, uom: each }
  - { qty: 1000, uom: each }
```